**Taking live artifacts and the rest to a new device**

A user who needs their live artifacts (interactive pages) on a new device cannot get them through an export, but an administrator's copy of their Claude Desktop on third-party (3P) data includes them. The same copy carries designs, slide decks, user-added design systems, attached files, scheduled tasks, skills, plugins, app preferences, and local MCP server settings. Chats, tasks, Code sessions, projects, project instructions, and memory come along too. This method applies to devices configured through MDM or through the Enterprise Admin Console.